**Q: Which direction does the traffic start in with an MCP tunnel? If Claude is the one using my private server, surely the connection opens from Anthropic's side?**

It opens from yours. An MCP tunnel gives Claude a path to a private Model Context Protocol (MCP) server, and the tunnel's connections start inside your own network. Since your side initiates them, your firewall doesn't need inbound rules for Claude to reach the server. That is why tunnels suit networks that can't allow inbound traffic from Anthropic's IP addresses.

You need access before setting one up. Claude Enterprise customers ask their Anthropic account team, and on Claude Platform, where MCP tunnels are in research preview, you request access to the preview.